**Q: Azure VM Scale Set, two user-assigned identities. How do I fetch the right Entra token for Claude API federation?**

On a VM or VM Scale Set, send a GET to the Azure Instance Metadata Service (IMDS) with the header `Metadata: true`. Since the resource has multiple user-assigned managed identities, add `client_id` to select one. In Python:

```python
import requests

response = requests.get(
    "http://169.254.169.254/metadata/identity/oauth2/token",
    headers={"Metadata": "true"},
    params={
        "api-version": "2018-02-01",
        "resource": "api://<APP_ID>",
        "client_id": "<IDENTITY_CLIENT_ID>",
    },
    timeout=5,
)
response.raise_for_status()
token = response.json()["access_token"]
```

The two IDs differ. `<APP_ID>` is the client ID of the app registration that represents the Claude API audience, and `<IDENTITY_CLIENT_ID>` is the client ID of the identity you want. Workload Identity Federation exchanges the returned token for an Anthropic access token.